The founder of a freelance-illustrator directory has stalled her launch. After people log in with their Claude accounts, the browser lands on a callback hosted by her identity vendor, and she has no way to edit that company's DNS. She has started building a forwarding page on her own site to get around it.

The forwarding page isn't needed for publishing. To publish a Sign in with Claude OAuth app (beta), you prove only the homepage's domain. A redirect URI, the address the browser returns to after sign-in, can be on another domain, such as an authentication vendor's.

She should register the vendor's URI before clicking **Submit for review** in the Claude Console, and then add the TXT record for her homepage's domain if asked. Timing matters: after the app is live, a new non-local redirect URI must be on a proven domain.